With four terminal windows each running Claude Code, a consultant named Pavel kept typing into the wrong client's session. He had resorted to sticky notes on his monitor to remember which window was which.

The Claude Code command `/rename [name]` renames the current session and shows the name on the prompt bar, so each window labels itself. Pavel can supply a name, or leave it out and let Claude Code auto-generate one from the conversation history:

```
/rename invoice-export
/rename
```

The first line sets his own label; the second produces one automatically. The command is also available in non-interactive mode (`-p`), so Pavel can name the sessions he runs that way too. Claude Code caps a session name at 200 characters.